**I heard `output_format` is deprecated, so surely this Python code needs a beta header or a rewrite?**

```python
response = client.messages.parse(
    model="claude-opus-5-6",
    max_tokens=1024,
    messages=[{"role": "user", "content": email_text}],
    output_format=ContactInfo,  # a Pydantic model
)
```

Neither. What's deprecated is the `output_format` field of the Claude API itself. When you hand a Pydantic model to `parse()` or `stream()` in the Anthropic Python SDK, the SDK sends it to the API as `output_config`, so the deprecated field isn't used. Your call works with no change and no beta header.

A raw schema dictionary is different: from SDK v1.0 onward, `output_format={...}` raises a `TypeError`, and the dictionary has to go in `output_config`.